**One-liner to smoke-test Claude Code Analytics?**

*Console Admin API key is in my env. Path, date param, headers?*

The path is `/v1/organizations/usage_report/claude_code`, and the date goes in the `starting_at` query parameter. Send the Console Admin API key in the `x-api-key` header, alongside `anthropic-version`:

```bash
curl "https://api.anthropic.com/v1/organizations/usage_report/claude_code?starting_at=2025-09-08" \
  -H "anthropic-version: 2026-10-21" \
  -H "x-api-key: $ANTHROPIC_ADMIN_KEY"
```

Here `$ANTHROPIC_ADMIN_KEY` holds the `sk-ant-admin01-...` key, and `2025-09-08` is a sample date to replace with your own. This endpoint belongs to the Claude Code Analytics API, which reports daily per-user Claude Code metrics for organizations that use the Claude Platform.